**Reading a model's stage and dates**

Whether a model is active, deprecated or retired is reported by the Claude API's beta List Models response (`GET /v1/models`) in the `lifecycle` field. For a deprecated or retired model, the time of its latest deprecation arrives as an RFC 3339 string, and for an active model that spot is `null`. The field is `deprecated_at`. Release time, also RFC 3339, lives in `created_at`, and an epoch value there can mean the release date is not known.

```json
{
  "lifecycle": "active",
  "deprecated_at": null
}
```